Which cut goes deeper for a gym-booking platform's coding agent: asking the same model to work less hard, or bringing in cheaper helpers? On Claude Platform these levers are the effort setting and subagents, and Anthropic compared both on 134 coding tasks on Claude Managed Agents in October 2026, against Claude Opus 5.5 alone at `medium`.

Dropping Claude Opus 5.5 to `low` cost 62% less and passed 9.1 percentage points fewer attempts. Keeping it at `medium` and adding Claude Haiku 5.5 subagents cost 30% less with no added prompt and 32% less with a delegation prompt, losing 3.3 and 4.2 points respectively. Lower effort saved about twice as much and gave up more passes.

The `low` comparison was added after the runs. Differences are paired by task within each run, with 95% bootstrap intervals over the 134 tasks (for `low`, 5.0 to 13.3 points).